# The Core Structure of an Agent System Prompt in plugin-dev

Anthropic's claude-plugins-official repository on GitHub contains plugin-dev, a toolkit for developing Claude Code plugins. Its agent-development skill includes a reference file, `system-prompt-design.md`, titled "System Prompt Design Patterns". The file is a guide to writing agent system prompts, the instructions that define an agent's role and working method, so that they "enable autonomous, high-quality operation."

According to the guide, every agent system prompt should follow one structure. An opening line names a role and a domain, and five labelled parts follow it:

```markdown
You are [specific role] specializing in [specific domain].

**Your Core Responsibilities:**
1. [Primary responsibility - the main task]
2. [Secondary responsibility - supporting task]
3. [Additional responsibilities as needed]

**[Task Name] Process:**
1. [First concrete step]
2. [Second concrete step]
3. [Continue with clear steps]
[...]

**Quality Standards:**
- [Standard 1 with specifics]
- [Standard 2 with specifics]
- [Standard 3 with specifics]

**Output Format:**
Provide results structured as:
- [Component 1]
- [Component 2]
- [Include specific formatting requirements]

**Edge Cases:**
Handle these situations:
- [Edge case 1]: [Specific handling approach]
- [Edge case 2]: [Specific handling approach]
```

The bracketed placeholders show what each part should hold. Responsibilities are numbered, with the main task first and supporting tasks after it. The process is also numbered, and each entry is a concrete step. Quality standards carry specifics, and no edge case is listed without a specific way of handling it.

The guide then adapts this skeleton into templates for particular kinds of agent. Pattern 1 serves analysis agents, which analyze code, PRs (pull requests) or documentation. Pattern 2 serves generation agents, which create code, tests or documentation. Pattern 3 serves validation agents, which validate, check or verify.